**Zoom CRC API: what's the base URL, and where's the official spec?**

The base URL for the Zoom Conference Room Connector (CRC) API is `https://api.zoom.us/v2`. The canonical definition of its endpoints is the OpenAPI JSON at https://developers.zoom.us/api-hub/crc/methods/endpoints.json. Both values come from `crc.md`, the CRC reference in the Zoom plugin of Anthropic's knowledge-work-plugins repository. Endpoint paths are appended to the base URL, so the call that lists managed rooms looks like this:

```
GET https://api.zoom.us/v2/crc/managed_rooms
```

For authentication details, the same reference points to a separate file beside it, `authentication.md`.